A drone-surveying firm stores a fingerprint of each website rule it has set for Claude in Slack, computed from change records. An engineer renamed a path from one map folder to another, and the fingerprint stayed identical.

Those records are Claude Tag's Activity Feed rule events, `ccr_agent_proxy_rule_created` and `ccr_agent_proxy_rule_updated`. They cover domain entries and the hosts and paths that get a Bundle credential. Comparing them doesn't show an edit to the text of a path pattern or path prefix, because no rule event holds that text.

The fingerprint should include the current text, taken by reading the domain entry or reading the credential with the Claude Tag API (beta, Claude Enterprise organizations only). One case can't be automated this way: the paths of a read-only credential appear only in claude.ai, so someone has to look there.